# Troubleshooting Claude Code mods: surprising results from API calls

These entries cover mods, the Claude Code plugins that register JavaScript or TypeScript hooks. The first two concern Claude Code's own requests seen in an `http.fetch` hook, which need Claude Code v2.1.321 or later. Where the built-in guard is loaded, those events arrive only for a mod that counts as the organization's.

## `value.text` is empty after `next(e)`

**Cause:** Claude Code consumes the response body itself and flags this with `value.isStreaming` set to `true`.

**Fix:** Get what you need from `value.status` and `value.headers`. If the goal was to replace the response with your own `text`, leave `isStreaming` off the `value` you return.

## The body is plain in the hook but is sent compressed

**Cause:** `e.init.compress` is set. Compression happens after your hook, and `e.init.body` holds the body before that step.

**Fix:** Forward the event with the field cleared:

```js
next({ ...e, init: { ...e.init, compress: undefined } })
```

## A method on your namespace opens the wrong relative path

**Cause:** You added the namespace in `engine.create`, and another mod's hook called the method. Until every hook on that event has returned, the `$` calls inside your method use the calling hook's context, so relative paths resolve against that hook's working directory.

**What to expect:** Once those hooks have returned, later calls from your method are back in your mod's own context.

## `$.prompt.submit` rejects inside that same method

**Cause:** The borrowed context applies here as well. `$.prompt.submit` rejects for as long as the turn is waiting on the hook that called your method.